**The OIDC JWT that got our tunnel installed is still sitting in a CI secret. That works for rotation too, right?**

No. That JWT, passed as `ANTHROPIC_IDENTITY_TOKEN`, will have expired since you installed the tunnel. To rotate the token of an MCP tunnel on Claude Platform (research preview) with programmatic access, mint a new one by following the Workload Identity Federation provider guide for your environment, and export it before re-running the setup component in your Docker Compose deployment:

```bash
export ANTHROPIC_IDENTITY_TOKEN=...
docker compose run --rm setup
```

The rotation also needs an incremented `--token-version`, your federation rule ID and your organization ID. Because the setup component authenticates through Workload Identity Federation, there is no API token for you to revoke.